**Do I need to care about mid-stream refusals in my Claude app?**

New to Claude Platform here. I read that a safety classifier can stop a response while it's streaming. Which kinds of apps does that affect?

**Answer:** That event is called a streaming refusal, and it matters in four situations:

- Your app shows text to users as it arrives.
- Your app acts on partial output, such as a tool call, before the response ends.
- Your app keeps a conversation going after a stream stopped early.
- Your app follows the events of a Claude Managed Agents session (Managed Agents is in beta).

A chat interface that prints tokens live and then accepts a follow-up message matches the first and third cases. If any item describes your app, add refusal handling to your stream code.